**To add our team rules, I appended `--append-system-prompt-file` after `"$@"` in the wrapper. It says append, so both prompts apply, don't they?**

They don't. On a Claude Code self-hosted runner at v2.1.281 or later (self-hosted environments are in public beta on Team and Enterprise plans), each prompt file flag takes a single value, and Claude Code keeps the last occurrence. The runner passes the server's appended instructions through that same flag, so adding `--append-system-prompt-file <path>` after `"$@"` replaces them with your file's contents. To layer instructions on top of the server's, put them in the runner image's `CLAUDE.md`, which the runner seeds into every session's user-level config. Then remove your extra flag and end the wrapper script with `exec "$CLAUDE_RUNNER_CLAUDE_BIN" "$@"`.